**Questions and answers: who can use Sign in with Claude, and from which surfaces**

Sign in with Claude is a beta Claude Platform feature through which an application accepts a Claude account as a login.

*Do both sides need an organization?*
The developer does: a Claude Console organization on the first-party Claude API (`api.anthropic.com`) is required. The user generally doesn't. If the request is confined to an account identifier, email address and name, a person without a Claude organization can sign in, unless the app is restricted to the developer's organization.

*What happens when the sign-up begins in a connector?*
A person who adds the connector from a chat suggestion or from its listing is offered **Continue with Claude** in a dialog box, provided Anthropic has turned it on for the listing. The connector's authorization server, which manages its login, signs the person in with Claude and sets up their account. The person comes back to Claude with the connection made.

*Does the connector need an OAuth app of its own?*
No. One registered OAuth app covers the connector and the product.

*Is there anything special about native or command-line clients?*
Yes. When a CLI, desktop or mobile app waits to learn how a sign-in ended, it must not fetch that result from the developer's back end, whether by polling or similar means. Doing so would open a way for someone else to sign in as the user.